L'Oréal achieved 99.9% accuracy on conversational analytics, according to Anthropic's December 9, 2025 article "How enterprises are building AI agents in 2026," which presented the company as its retail-sector example. Anthropic wrote that this enabled 44,000 monthly users to query data directly instead of waiting for custom dashboards.